Two products at a bike-sharing company, a repair-ticket classifier and a rider help bot, share one pile of API keys that the backend developer tells apart by name prefixes. He wants each product in a compartment of its own, with billing still central.

A Claude Platform workspace is that compartment: it separates projects, environments or teams inside one organization. His organization role is developer, though, and only organization admins can create workspaces, so he hands these steps to an admin:

1. Go to the Workspaces page in the Claude Console, `platform.claude.com/settings/workspaces`.
2. Click **Create workspace**, which opens `platform.claude.com/settings/workspaces/new`.
3. Type a name, such as "Repair tickets", and pick a color for visual identification.
4. Click **Create workspace** again to finalize.

The admin must then add him to the new workspace, since organization developers and users don't join one automatically.